**A session's `budget` covers its workflow runs**

`budget` (`Budget` in C# and Go) on a Claude Managed Agents session (beta) also governs that session's workflow runs, the background executions of programs that the agent writes. The amount is in cents, so "500" is $5. Each model request made by a run counts toward it, and when it is reached, all open runs pause. The stop isn't exact: a thread finishes the model request it has already started, so a run can go over by one request per working thread.